"This one is marked read-only, so Claude can't write to the warehouse system with it, right?" A developer at a wholesale grocery distributor was reviewing the credentials in a Claude Tag Bundle and had found one with `read_only` set to `true`.

The inference is wrong. In the Claude Tag API (beta, Claude Enterprise organizations only), `read_only` describes what the API itself can change about the credential. It does not describe what Claude can do with that credential. A `true` value means an update or delete request through the API returns `400` with `credential_read_only`, and that people change or delete the credential in claude.ai.

So the flag can't answer the question about writing inventory records. To restrict what the secret permits, the developer should limit it at the warehouse service, since even a credential's path prefixes don't replace the service's own permissions.